The asset-comps synthesis phase (`anthropics/life-sciences` repository) reads `waypoints/enumeration.json` and `waypoints/findings.json`, then writes the competitive map to `<workdir>/waypoints/competitive_map.md`. Next it searches that file for lines starting with a list marker: `-`, `*` or a number and a dot, each followed by a space. Any bullet outside "Other programs", Gaps and Sources is rewritten as sentences or a table row, and the search repeats until none remain. The instructions warn against skipping this step because first drafts usually have some.